Error handling in a freight brokerage's admin tool branches on error codes such as `credential_limit_exceeded`. One day a request to add a credential to a Claude Tag Bundle fails with `400`, no branch matches, and the tool shows a blank message.

In the Claude Tag API (beta, Claude Enterprise organizations only), a credential request that is outside a per-field limit returns `400` with no error code. Limits exist on `display_name`, `allowed_hosts`, `path_prefixes`, `headers`, a header's `name` or `value`, `username`, `password`, `key`, `private_key`, `jwt_lifetime_seconds`, `token_endpoint`, `issuer`, `audience`, `subject` and `scope`.

The tool needs a fallback branch for a `400` without a code, prompting a check of those fields' sizes, counts and ranges; `display_name`, for example, allows 255 characters. When the API refuses any field in a request that adds a credential, it stores nothing, so the corrected request can be sent again.